HubSpot's Daniel Jacobson gave a third piece of advice for Claude Cowork: treat personal and team knowledge bases as architecture. In Jacobson's view, improvements to information scaffolding often compound as much as, or more than, model improvements. The Director of Product Management for Developer Products also named a pitfall, which is letting Cowork stay generic: "Week one feels magical, week five feels disappointing if you didn't invest in scaffolding." Jacobson said skills, connectors and structured memory turn it from a chatbot into a thinking partner.